# Decision guide: which signals justify trusting an MCP skill?

A host that loads Agent Skills from servers under the MCP Skills Extension (SEP-2640, created 2026-04-23, Final) sees several signals that look like evidence of trust. This guide sorts out what each one supports.

| Signal | What it supports | What it does not support |
| - | - | - |
| The server is connected | Reading its skills | Treating the content as authoritative |
| A familiar skill name | Lookup within one origin's namespace | Authorship or endorsement |
| A matching digest | Listing and fetched file are consistent | Trust in the content or the server |
| An annotation in `_meta` | An intermediary's provenance or verification note | Any meaning defined by the extension |

**Connection.** Skill text stays untrusted model input with ordinary prompt-injection defenses. It MUST NOT carry more authority than other context, and explicit user policy governs loading.

**Names.** A name binds to whatever bytes its origin serves now, and a malicious server can borrow a popular one. Resolve names per origin using a host-assigned label in place of `serverInfo.name`, never let an MCP skill silently shadow, replace or intercept a same-named skill from another origin (local filesystem skills count), and surface collisions to the user, which the extension says hosts SHOULD do.

**Digests.** The server that supplies the content also supplies these unsigned values. They are no defense against that server, or against an intermediary altering listing and content together.

**Annotations.** Intermediaries MAY attach them under a reverse-domain prefix of their own, staying out of the reserved `io.modelcontextprotocol.skills/` prefix.

**No fixed file set.** When `resources` is `"dynamic"`, an approval cannot be bound to content. Declining to load the skill is permitted; stretching a persisted approval over what the server currently serves is forbidden.